**Two colleagues read Claude Fable 5.1 chat transcripts**

"These answers are walls of text," Priya said. Their tutoring app had just moved from Claude Fable 5 to Claude Fable 5.1 on the Claude API.

Tomas thought two separate things were happening. The first was density: Claude Fable 5.1 uses few stock phrases and little unexplained jargon, but in some cases its sentences run longer than Claude Fable 5's and it breaks paragraphs less often. The second was their own system prompt, which still said never to use bullets or bold.

"We added that because older models overused both in chat," Priya said.

"Claude Fable 5.1 leans the other way," Tomas answered. "It uses bold less, and it's less likely to reach for headers, lists or quotation marks. We should delete that line or replace it with a rule about when formatting fits."

They agreed on a rule with three parts. Lists and bullet points are for when the person asks, or when the content is multifaceted enough that they help clarity. An explicit request for minimal formatting always means no bullet points, headers, lists or bold. Conversational, personal or emotional exchanges stay in plain prose.

Priya asked what to do about the density. Tomas suggested an instruction defining the anti-pattern, "mannered prose": metaphor and flourish standing in for direct statement, as when a writer says "this point earns its keep" for "this point still matters." The instruction ends by telling the model to use the literal phrase when one is available. A user message is the preferred place for it, though the system prompt also serves.

"Is there a shorter form?"

There was, and it also tends to work:

```text
Please remove all mannered prose.
```